Advisors who want Claude to help pick a benchmark, build a portfolio, review its observations and opportunities, project wealth, run a portfolio review, or analyse capital gains and tax can find those skills in one Claude marketplace plugin. It also handles capability routing for AC360, short for Advisor Center 360°. According to the marketplace listing, the skills do this work using Advisor Center MCP (Model Context Protocol) tools, and the plugin is named BlackRock Advisor Center.